Tomás is a new assistant at a garden centre, and his manager has asked him to write up the spring sale email in Poptin for review on Monday. He wants help with the wording and setup, but he is nervous that an unfinished message might reach customers over the weekend.

The `draft-poptin-campaign` skill is meant for this stage. It is one of 14 skills in Email Campaigns - Automations.app, a plugin on the Claude marketplace. The skill creates or edits a Poptin draft of a newsletter, promotion or announcement, with verified sender details. A spring sale counts as a promotion, and the same skill can edit the draft after his manager comments.

On his worry, the skill's instruction is explicit: "never send it as part of drafting". The plugin is instruction-only, so the garden centre has to connect Poptin separately.